`maxEffortLevel` and `modelSettings` are two Claude Code settings that deal with effort level. `maxEffortLevel` caps the effort level for every model or per model, and the cap applies on every provider. `modelSettings` keeps a saved effort level or auto-compact window for each model, and it can also cap one model's effort. Both keys are valid in any settings file, whether user (`~/.claude/settings.json`), project (`.claude/settings.json`), local (`.claude/settings.local.json`), or managed.